A team lead at a logistics firm inherited an internal portal with an embedded meeting feature and no notes on which release it used. Before letting a colleague follow the guidance in a Claude plugin, she wanted to know which release that guidance was written for.

The Zoom Meeting SDK Web skill, in the partner-built Zoom plugin of Anthropic's knowledge-work-plugins repository, states this in its footer: "Based on Zoom Web Meeting SDK v3.11+". Its examples, such as `ZoomMtgEmbedded.createClient()` for the embeddable Component View, are therefore documented against version 3.11 and later. The practical step is to find the `@zoom/meetingsdk` entry among the portal's dependencies and compare its version with that baseline. If the portal is on something older than 3.11, it falls outside the range that the skill says it is based on.